**When a new Claude Console user's role is chosen**

Deciding what role new people will have in a Claude Console organization happens while the invitation is being prepared. An Admin who is about to invite teammates should therefore know the intended role in advance. With the addresses typed in, the Admin picks that role for the new users from a drop-down, and only then clicks the "Send Invites" button.